"Not tried: above your cost limit" can appear beside a change in the report of a measured search on a Claude API workload's latency. The note marks a change that costs extra and was given a price and a description instead of a measurement. This happens when the user has neither named a cost limit per task nor asked for speed at any price; pairings that could stay within the limit are excepted and do get measured. Changes handled this way are called paid levers.